Dana, who runs a daycare, made one trip to a warehouse store for snacks, cleaning supplies and printer paper, and filed each under its own category. Her books now show three rows with the same store and date, and she fears they'll be treated as repeated entries.

The QuickBooks reference in the month-end-prep skill of Anthropic's small-business plugin describes this as a split transaction: a single purchase divided across multiple categories. It appears as multiple rows with the same date and vendor but different amounts, and those rows are not duplicates. The skill tells Claude to group rows by `TxnID` before flagging any duplicates, because rows that share an ID are splits of one transaction. Dana's three rows would carry the same `TxnID`, so grouping them first shows a single shopping trip.